A university instructor preparing a workshop on search with Claude had typed up twenty fake product blurbs as practice data, too few to make the results interesting. The Claude Cookbook's February 2024 Python notebook "Retrieval-augmented generation using Pinecone" offers a larger sample: an Amazon products dataset with over 10,000 product descriptions, distributed as the JSONL file `amazon-products.jsonl`.

```python
import pandas as pd

!wget https://www-cdn.anthropic.com/48affa556a5af1de657d426bcc1506cdf7e2f68e/amazon-products.jsonl

data = []
with open("amazon-products.jsonl") as file:
    for line in file:
        try:
            data.append(eval(line))  # noqa: S307
        except (SyntaxError, ValueError):
            # Skip malformed lines in the dataset
            pass

df = pd.DataFrame(data)
```

The try/except block skips malformed lines, and the remaining records go into a pandas DataFrame. The descriptions that get embedded later come from the `text` column, pulled out with `descriptions = df["text"].tolist()`. The instructor can run `display(df.head())` and `len(df)` to show students the first rows and the record count.